On the operations team of a hotel chain, Tomás has the ID of one stored secret and a checklist: look at it, change it, and eventually remove it. He wonders whether that means learning three different URLs.

It means one URL. In the beta Claude API for vaults, a single credential is addressed by its vault ID and its credential ID, and three methods act on that path:

```
GET    /v1/vaults/{vault_id}/credentials/{credential_id}
POST   /v1/vaults/{vault_id}/credentials/{credential_id}
DELETE /v1/vaults/{vault_id}/credentials/{credential_id}
```

`GET` retrieves the credential, `POST` updates it, and `DELETE` deletes it. The update goes through `POST` on the credential's own path, so Tomás writes that method into his script for the change step. He fills in `{vault_id}` and `{credential_id}` once and reuses the path for all three calls.